Before proposing it to his lab, a graduate student wants to try Claude Code with its commands running somewhere other than directly on his laptop. He has never written a container configuration.

The reference dev container in the `anthropics/claude-code` repository lets him try it. A dev container is a Docker container that his editor connects to, and commands that Claude runs execute inside it. The steps are:

1. Install VS Code and the Dev Containers extension.
2. Clone the `anthropics/claude-code` repository and open it in VS Code.
3. Click **Reopen in Container** when prompted, or run **Dev Containers: Reopen in Container** from the Command Palette.
4. After the container finishes building, open a terminal with `` Ctrl+` `` and run `claude` to sign in and start the first session.

The container is a working example and not a maintained base image.